# How to handle system-role messages in the Claude Go SDK v2

The Go SDK v2 sends API version `2026-10-21` and represents a message as a union, in which `OfSystem` holds the system message. System messages need more care in the upgrade than user or assistant ones.

**Step 1. Outside beta, supply text blocks.** `SystemMessageParam.Content` is a `[]TextBlockParam`. With `textBlocks` of that type:

```go
anthropic.MessageParam{OfSystem: &anthropic.SystemMessageParam{
	Content: textBlocks,
}}
```

Other SDKs have the same restriction. In C# v13, `SystemMessageParamContent` holds a string or a list of `TextBlockParam`, and a `List<ContentBlockParam>` no longer converts to it. Java v3's `SystemMessageParam.Content` also uses `TextBlockParam`.

**Step 2. In beta, use the system block union.** `BetaSystemMessageParam.Content` is a slice of `BetaSystemMessageParamContentUnion`, which holds a `text`, `tool_addition` or `tool_removal` block. Wherever you passed `anthropic.NewBetaTextBlock("Be brief.")` to `NewBetaSystemMessage`, pass this:

```go
anthropic.BetaSystemMessageParamContentUnion{OfText: &anthropic.BetaTextBlockParam{Text: "Be brief."}}
```

**Step 3. Move `ClearAt` and `OutputConfig`.** Set them on `BetaSystemMessageParam`, since `BetaMessageParam` no longer has them. Change the prefix `BetaMessageParamClearAt` to `BetaSystemMessageParamClearAt` on the type and its constants.

**Step 4. Check calls to `mcp.ToMessage`.** It accepts `user` and `assistant` only, and any other role produces an `*mcp.UnsupportedValueError`. Version 1 copied whatever role it was given.

**Step 5. Review code that edits copies.** A copied `MessageParam` points at the same underlying message as the original. Setting `duplicate.OfUser.Content`, for example, changes both values, while setting `duplicate.Content` in v1 affected the copy only.